Results for Claude Sonnet 5.5 that carry the date September 24, 2026, in Anthropic's Claude Platform guide "Optimizing for cost and intelligence" came with two conditions. First, the runs used a pre-release build of the model. Second, none of the attempts was answered by a fallback model, that is, a different model responding in its place. Both statements apply to the runs of that date.